**"Invite domain not allowed" in Claude**

"Invite domain not allowed" is an error that can appear when an admin tries to re-add people to a Claude organization, for example during cleanup after a OneLogin email mismatch between single sign-on and SCIM provisioning. It indicates that the organization's domain may not be verified in Claude. The remedy is to contact Anthropic Support. The OneLogin mismatch itself affects Enterprise plans and Console organizations that use SCIM provisioning.